**Our callback server was down when a customer approved us. Did Anthropic email them a confirmation anyway?**

Not if your back end never exchanged the code. For Linked billing in the Claude Platform OAuth beta, the linking email depends on that exchange:

- The customer approves and your back end exchanges the code: an email goes out.
- The customer approves but the code is never exchanged: no email.
- A customer who is still linked approves again: no email.

When a linking or unlinking email does arrive, it links to the customer's Linked platforms page in their Claude Console. A missing email doesn't prove that linking failed, since some organizations get no emails at all.